An AWS account that another Anthropic organization has already used doesn't have to be replaced when your Amazon S3 bucket fails to activate as customer-owned storage (External Storage, Enterprise Frontier Safeguards beta). Confirm that the setup file you deployed is the one for this bucket, and retry the Admin API activate call. A fresh bucket name, with its own key and roles, is the next move when the retry fails or when no other organization ever used the account. A repeat failure on the new bucket goes to your Anthropic account team. These steps address the `already_registered` check.